A beekeeping logbook app offers two buttons. One fetches a finished hive report from the Claude API, and the other shows the report while it is being written. The developer wants a single plan for failures and finds that the same handler behaves differently for each button.

With the Claude API SDKs, the moment of failure decides how you catch it. A request that fails before any stream begins can be caught three ways: by error code (such as `enforced_spend_limit_reached`), by HTTP status (such as 429), or as a connection failure. Once a stream is running, the API reports a problem as an error event, which status branches and code-class branches miss. The handler has to inspect the event's `error.type`, for example `overloaded_error`, or read its error code value and compare it. These handling patterns need the latest version of the SDK.